**Q: Am I right that something like "read file X" is a waste of a slot in a skill's triggering test set, however good the description is?**

Yes, in the view of the skill-creator skill in Anthropic's claude-plugins-official repository. It calls simple queries like "read file X" poor test cases, because they won't trigger skills regardless of description quality. Trigger eval queries, the prompts used to measure whether Claude invokes a skill, should be substantive enough that Claude would actually benefit from consulting one. The advice follows from the skill's account of triggering, in which Claude only consults skills for tasks it can't easily handle on its own.